A few points of pass rate traded for a proportionally much bigger cut in cost per task: that was the measured outcome on coding work when the model was shown a smaller token allowance. The loss in pass rate grows with further tightening, so the exchange gets more expensive in quality. The allowance is the Claude API's task budget, a beta feature that the model uses to pace itself and that some current models lack. Results on another workload need their own measurement.